**`claude plugin validate` says file not found. My plugin is definitely there. What gives?**

The Claude Code validator is probably looking in the wrong place. Two messages point to this:

- `File not found: <path>` means the path you gave doesn't exist or has no manifest.
- `No manifest found in directory. Expected .claude-plugin/marketplace.json or .claude-plugin/plugin.json` means the directory has no manifest under `.claude-plugin/`.

Point the command at the root of the plugin or marketplace, which is the directory that contains `.claude-plugin/`. If you are already at the right directory and simply haven't written a manifest yet, create `plugin.json` for a plugin or `marketplace.json` for a marketplace inside `.claude-plugin/`, then validate again.